**Which Bedrock listing in the Go SDK uses `BidirectionalPageCursor`**

Listings of agents, agent versions, session events, threads, thread events and memory stores in the beta Bedrock namespace of anthropic-sdk-go come back as `*pagination.PageCursor`. The listing of sessions breaks that pattern. GET /v1/sessions yields a `*pagination.BidirectionalPageCursor` of `anthropic.BetaManagedAgentsBedrockSessionListItem`, so a Go variable that stores it needs that type. The method concerned is `client.Beta.Bedrock.Sessions.List`.

```go
var params anthropic.BetaBedrockSessionListParams
var page *pagination.BidirectionalPageCursor[anthropic.BetaManagedAgentsBedrockSessionListItem]
page, err = client.Beta.Bedrock.Sessions.List(ctx, params)
```